A setup script, added to a Claude Code cloud environment, installs tools for the cloud threads of a Claude project. Cloud threads are the cloud sessions that Claude starts for tasks you send to the project conversation. If a thread reports "Setup script failed", fix the script in the environment, then ask Claude in the project conversation to run the task in a new thread so that the script runs again. Projects are in public beta on Pro, Max, Ultra, Team, and Enterprise plans.